Max output is the largest number of tokens a model can generate for one request, and on `claude-haiku-4-5` (Claude Haiku 4.5) it is 64K. That figure is the lowest among the 18 current models on the Claude API. Each of the other 17 allows 128K, so a request needing between 64K and 128K output tokens can go to any of them. Availability narrows that list slightly: `claude-mythos-5-2`, `claude-mythos-5-1` and `claude-mythos-5` reach 128K too, but only verified organizations can use them.